**Q: Two Code questions for Claude Desktop. I own a shared project and need to remove someone who changed teams. Also, can I fix a message after it's queued?**

Claude Desktop v1.22209.0 (2026-07-16) added controls to Code for both.

For membership, project owners gained the ability to remove members from a shared project and to copy an invite link from the members dialog. These controls are for project owners.

For the queue, each queued message gained its own row of actions, with right-click support:

- **Edit in composer**
- **Send now**
- **Remove**

To fix a queued message, choose Edit in composer on its row.